Before running the test suite of Anthropic's C# SDK (anthropics/anthropic-sdk-csharp), a QA analyst wants to know what it will contact and whether it will reach real cloud accounts.

According to the repository's CLAUDE.md, `./scripts/test` first starts a Node-based mock API server through `./scripts/mock`, on port 4010. She can instead point `TEST_API_BASE_URL` elsewhere. Only the generated `Services` tests and their `*MultiClientTest` wrappers talk to that server. Everything else, including the generated `Models` tests, runs without it.

Live tests against real cloud providers only run with `ANTHROPIC_LIVE=1`, so they stay off unless she sets that variable.